With a Standard Azure Key Vault, the 256-bit AES key (`--kty oct-HSM --size 256`) that Anthropic strongly recommends for Claude's customer-managed encryption keys (CMEK) isn't available, so you create a software-protected RSA key. The command below works in any vault, with `<ORGANIZATION_UUID>` set to your Anthropic organization ID in lowercase.

```bash
az keyvault key create \
  --vault-name <your-vault-name> \
  --name <your-key-name> \
  --kty RSA --size 3072 \
  --ops wrapKey unwrapKey \
  --tags anthropic-org-<ORGANIZATION_UUID>=true
```

A Premium vault also offers hardware-protected RSA, selected with `--kty RSA-HSM --size 3072`.